**Decision guide: choosing a research or video command in the QuickDesign CLI**

The QuickDesign CLI (`@quickdesign/cli`) groups competitor ad research under `spy` (Spy Brands) and video work under `video`. The right command depends on the goal.

**To study existing ads**

- For a brand known by name, use `spy brands [--search] [--limit]` or its search alias, `spy search <query>`.
- With a brand ID in hand, `spy brand <brandId>` fetches the brand and `spy brand-ads <brandId> [--status] [--sort] [--limit]` lists its ads.
- For top ads across brands, run `spy best-ads [--limit] [--category-id] [--status]`.
- For a feed, choose `spy trending` or the personalized `spy for-you`, which requires authentication.

**To create a video**

Run `quickdesign video generate` with `--prompt` and a `--provider` of `sora2`, `kling`, `seedance` or `ugc`. Two rules tie inputs to providers. Seedance 2.0 reference-to-video (r2v) is activated by passing at least one `--reference-image`. The `ugc` provider needs `--image` and `--audio` together. Other options include `--duration`, `--aspect-ratio`, `--resolution`, `--wait` and `-o`.

**To return to a video started earlier**

Keep both the provider name and the job ID. `video status <provider> <jobId>` checks once. `video wait <provider> <jobId> [--timeout] [-o path]` resumes polling, times out after 30 minutes by default, and can download the file. `video history <provider>` lists that provider's jobs.

**To upscale a video**

Pick Topaz or ByteDance:

```text
quickdesign video upscale --video <url> --provider <topaz|bytedance> [--factor] [--wait] [-o path]
```

Upscale jobs have their own trackers, `upscale-status`, `upscale-wait` and `upscale-history`, separate from the generation commands.